One update scope, `zoom_events:update:vod_channel`, covers two Zoom Events endpoints: VOD channel actions and Update VOD channel, where VOD stands for Video On-Demand. Listing channels is granted by a differently shaped name, `zoom_events:read:list_all_vod_channels`. Creating a channel, getting its details and deleting it correspond to `zoom_events:write:vod_channel`, `zoom_events:read:vod_channel` and `zoom_events:delete:vod_channel` respectively. An `:admin` variant accompanies each. The pairings are recorded in the Video On-Demand table of `granular-scopes.md`, the granular OAuth scopes reference in the Zoom plugin of Anthropic's knowledge-work-plugins repository.